**Is Cowork just another name for chatting with Claude?**

No. Anthropic describes Cowork as "Claude you can hand off work to, not just chat with." The difference lies in how a task is given and what comes back. With Cowork, a person describes what they need and points it at the source material, and Cowork returns a finished output. This description introduces Anthropic's webinar "Cowork for Nonprofits," where the finished output in question is a nonprofit deliverable such as a report. In Anthropic's framing, then, the user supplies two things, a description of the result and the material to draw on, and Cowork takes over the job of producing the result.